**Q: Isn't `compact_20260112` just another name for the `compaction` parameter? If so, I assume async tools rule it out.**

They are separate things in the Claude Messages API. The `compaction` parameter is compaction on demand, which isn't available with async tools (tools whose calls can return results later). The `compact_20260112` edit is compaction at a token threshold, and it is supported.

One habit has to change when you use it. Ordinarily you can drop the messages that precede a `compaction` block. If an async call was still running at that block, keep those earlier messages so that the call can still accept results. Don't treat the end of the call as the signal to delete them either: keep them even after the call ends.